Claude Sonnet 5.6 and Claude Haiku 5.5 match on three specifications: a 1M-token context window, a 128K-token maximum output on the synchronous Messages API, and a default effort of `medium` on the Claude API. They part ways elsewhere. Claude Sonnet 5.6 costs $2 / $10 per million tokens (input / output), has always-on adaptive thinking, and has an October 2026 reliable knowledge cutoff. Claude Haiku 5.5 starts from $0.10 / $0.50, uses adaptive thinking, and has a June 2026 cutoff.